Priya runs support tooling for a company whose European team works on AWS and whose American team works on Google Cloud. Her prototype starts an order-lookup agent through `https://api.anthropic.com`, and she fears she must write the request twice more from scratch.

She does not have to. The beta Create Session endpoint of Claude Managed Agents (POST `/v1/sessions`) can be called through `https://api.anthropic.com`, through Claude Platform on AWS, and through Google Cloud (Anthropic managed). In the curl examples, all three share the same JSON body and the same `Content-Type`, `anthropic-version` and `anthropic-beta` headers. The URL and the authentication are what differ:

- Direct: `Authorization: Bearer $ANTHROPIC_API_KEY`.
- Claude Platform on AWS: the host `aws-external-anthropic.$AWS_REGION.api.aws`, with SigV4 signing.
- Google Cloud (Anthropic managed): the host `claude.googleapis.com`, with a Google Cloud access token.

Priya can keep one payload builder and swap only the address and credential code per platform.